Priya leads a small team that has built a tutoring app on Zoom's Video SDK, and she wants a list of every usage and log report her backend could pull before planning an internal dashboard. The Zoom Video SDK API reference, `video-sdk-api.md` in the rest-api skill of the partner-built Zoom plugin (anthropics/knowledge-work-plugins), gives her that list. Its Video SDK Reports tag holds five operations, all of them GET requests under `/videosdk/report/` on the base URL `https://api.zoom.us/v2`:

```
GET /videosdk/report/cloud_recording
GET /videosdk/report/daily
GET /videosdk/report/operationlogs
GET /videosdk/report/telephone
GET /videosdk/report/webhook_logs
```

The file mirrors the official Zoom API Hub OpenAPI document, and its methods and paths are generated from that document's `paths` object. Scopes are defined per operation, so Priya should check each API Hub operation page for the exact scopes before implementing the calls.